"Our vendor built this connector against the older layout of the spec. Is it still conformant?" Dmitri, an IT administrator, asks this about a Model Context Protocol (MCP) server written when request parameters were defined inside each method:

```ts
export interface CallToolRequest extends Request {
  method: "tools/call";
  params: {
    name: string;
    arguments?: { [key: string]: unknown };
  };
}
```

The relevant change is SEP-1319, an MCP proposal created on 2025-08-08 (status Final). It replaces that inline definition with `params: CallToolRequestParams`, a reference to a standalone schema holding the same fields. An MCP client or server that is compliant with the old inline structure remains compliant with the new decoupled structure, because the resulting JSON payloads are identical.

Dmitri therefore needs no vendor update for SEP-1319, provided that the server was compliant in the first place. Protocol changes made after finalization are a separate matter, covered by the current MCP specification and its changelog.